**Q: Do I have to write my own tool schemas for click, type and screenshot to give Claude desktop control?**

No. Anthropic defines the computer use tool as a client toolset: a bundle of tools whose definitions come from Anthropic and whose calls your application executes. One entry in `tools` gives Claude 17 member tools, among them `screenshot`, `left_click`, `type` and `zoom`. With the Python SDK for the Claude API:

```python
client = anthropic.Anthropic()

response = client.messages.create(
    model="claude-opus-5-6",
    max_tokens=1024,
    tools=[{"type": "computer_toolset_20260801"}],
    messages=[{"role": "user", "content": "Save a picture of a cat to my desktop."}],
)
```

That single `computer_toolset_20260801` entry covers all 17 members, and this request needs no beta header.